# File and command boundaries in Claude Code, July 2026

Three Claude Code releases in mid-July 2026 adjusted where the boundaries around files and commands sit. They touched the sandbox, permission prompts, hook conditions and `/rewind`.

The sandbox can restrict both the files that commands reach and their outbound network traffic (egress). Version 2.1.216 (July 20, 2026) made these separable with the `sandbox.filesystem.disabled` setting, which skips filesystem isolation while network egress control stays in force. The same release made `/rewind` more cautious about links. Where a tracked path is a symlink or a hard link, `/rewind` stopped restoring or deleting files through it, and it began reporting the number of paths skipped.

Version 2.1.214 (July 18, 2026) tightened two command families. A `docker` command that carries a daemon-redirect flag (`--url`, `--connection`, `--identity`, or Podman's remote mode) gained a permission prompt, having previously run without one. This covered the Podman `docker` shim as well. A `file` command with `-m`/`--magic-file` or `-f`/`--files-from` lost its automatic approval as a read-only command and began to require permission.

That release also split the meaning of one path pattern. In a hook's `if:` condition, a single-segment pattern such as `dir/**` was narrowed to match only `<cwd>/dir`, the directory directly under the working directory. Any-depth matching in a hook condition needs `**/dir/**`. The `deny` and `ask` permission rules were not narrowed and kept their any-depth match.

For auto mode, in which a classifier judges certain commands instead of a permission dialog, version 2.1.212 (July 17, 2026) supplied a way back to the default configuration:

```bash
claude auto-mode reset
```

The command asks for confirmation before it restores the defaults, and `--yes` skips that prompt.